A spreadsheet of misrouted tickets is growing at a language tutoring marketplace, and staff fix each one by hand. The router calls `claude-haiku-5-5` through the Claude API. Looking down the list, the developer sees the same kinds of message repeating.

Claude might misclassify support tickets in certain edge cases. Customers may make implicit requests, hinting at a need without stating it. They may express dissatisfaction, and the emotion gets priority over the underlying problem. They may raise multiple issues, obscuring the primary concern. Other cases might be unique to the deployment, such as messages that mix two languages.

The remedy lies in the classification prompt: add explicit instructions or examples showing how Claude should handle each edge case. That means real examples with their underlying intent, directions on when sentiment matters, and a clear prioritization of intents.